**Q: My board keeps saying grants are a numbers game and we should apply for everything we're eligible for. Is that sound for a tiny team like ours?**

The grant-rfp-writer skill in Anthropic's Small Business plugin argues against it. Its go/no-go reference, the checklist for deciding whether to bid, says small organizations lose more to over-bidding than to under-bidding. The reason it gives is that "every evening spent on a 5% chance is an evening not spent on a 40% one."

It advises weighing cost to bid, meaning the preparation hours honestly counted, against a realistic probability of winning. Being eligible gets a solicitation past only the first of the reference's five checks.